Hana, an engineering manager, saw Claude commenting on another team's GitHub pull requests and wants the same for her repository. Her developers have looked for a switch and found none that they can use.

The feature is Code Review, a managed service that a Claude organization turns on for a set of GitHub repositories. Setup belongs to Owners and Claude Ship admins. They turn it on and choose, for each repository, when reviews run and at what level, meaning how thorough they are. A repository can be set to **Once after PR creation**, **After every push** or **Manual**.

Hana should ask an Owner or Claude Ship admin and say which timing she wants. If her plan doesn't include Code Review, her developers can still review a branch locally with `/code-review` from a Claude Code session.